**Two skills in the Poptin plugin, compared**

The Claude marketplace plugin Pop Ups & Forms - Poptin includes one connector and two skills. Its connector, Poptin Popups and Forms, connects to `mcp.popt.in`. The skills, `analyze-poptin-popups-and-forms` and `manage-poptin-popups`, both deal with Poptin popups and embedded forms, and they differ in what they do with them.

| | `analyze-poptin-popups-and-forms` | `manage-poptin-popups` |
|---|---|---|
| Main job | Reviewing performance and rankings | Inspecting and managing existing items |
| Applies to | Poptin popups and embedded forms | Existing Poptin popups and embedded forms |
| Named actions | Review, using the connected Poptin account | Rename, pause, resume, domain changes, deletion |
| Other listed use | None listed | Explaining current limits on popup creation and design |

The analysis skill answers questions about results. Working from the connected Poptin account, it reviews how popups and embedded forms perform and how they rank.

The management skill covers both looking at items and changing them. It can inspect a popup or embedded form that already exists and then act on it, whether that means giving it a new name, pausing it, resuming it, changing its domain or deleting it. Poptin's description gives this skill a second use as well: explaining the current limits on creating and designing popups. A question about those limits therefore belongs with `manage-poptin-popups`, alongside the actions on existing popups and forms.